Scenario design is the step that comes before any config is written for a new breakout, an agent exercise in Anthropic's agent-sdk-workshop repository. The author decides three things. First is the agent's job, stated in one sentence, such as "Triages incoming support tickets." Second is the data it needs, found by asking what a human doing this job would have open on their screen. Third is the interesting judgment call. All three answers are written into the breakout's README before the config is touched.